Leaving `.thinking(...)` out of a Java SDK request has different results across Claude Opus versions. On Opus 4.7 and Opus 4.8 the omission yields no thinking. Point the same code at Claude Opus 5 and the model runs adaptive thinking, choosing when and how much to think, because thinking is its default. For Opus 5, the omission matches this explicit `ThinkingConfigAdaptive` call:

```java
.thinking(ThinkingConfigAdaptive.builder().build())
```